Human review and automated evaluation are different things on Claude Managed Agents (beta). If your requirement is that somebody inspects a tool's calls before execution, the permission policy to choose is `always_ask`. Automated evaluation serves a separate need: long runs, where approving each call by hand is not feasible and the server does the checking instead. That policy is `auto`. It does not stand in for a reviewer, and its decision on a call can be influenced by text that appeared in a previous tool result.